**Is there one scope for a security review tool, or do I have to tick read scopes API by API?**

*I'm setting up an Enterprise Admin API key for a Claude Enterprise security review. The tool has to look at members, plugins and connectors, and the scope list is long.*

Look at `read:org_audit`. Scopes are the permissions you select on an Enterprise Admin API key, and this one cuts across five APIs. A key that holds it can call:

* all read endpoints of Admin API user management
* all read endpoints of the Compliance API
* each `GET` endpoint of the Plugins API
* each `GET` endpoint of the Connectors API, which is in beta
* the read endpoint for the IP allowlist, also in beta

Members, plugins and connectors all fall inside that list, so the single scope serves your tool.